"Model and knobs are exposed, not hard-coded" is a harness check in the Phase 1 audit checklist of Anthropic's eval-audit-and-sweep skill. Claude locates where the model ID is set in the eval. If it is buried in the call site rather than passed in, the skill's Phase 2 sweep, which runs the eval across models and inference parameters, will need a refactor first. The checklist says to surface `model` as a top-level argument to whatever "run the eval" entrypoint exists, ideally along with temperature, reasoning/thinking settings and the output-token cap.